**Q: Our small team is stretched thin at quarter end. My understanding is that workpapers from Anthropic's Finance & Accounting plugin can go straight into the audit file without anyone checking them. Is that correct?**

That is mistaken. The README of the Finance & Accounting plugin, in Anthropic's anthropics/knowledge-work-plugins repository, states that the plugin assists with finance and accounting workflows but "does not provide financial, tax, or audit advice."

It then sets a review expectation in these words: "All outputs should be reviewed by qualified financial professionals before use in financial reporting, regulatory filings, or audit documentation." Audit documentation is one of the three named uses, so workpapers fall under the warning. Because it covers all outputs, the same review applies to journal entries, reconciliations and income statements that the plugin prepares for those purposes.